**Availability reference: platforms and models for Claude Managed Agents**

Claude Managed Agents is Anthropic's configurable agent harness that runs in managed infrastructure. The product has beta status, identified by the beta header value `managed-agents-2026-04-01`.

**Platforms.** It can be used on four platforms, and it is in beta on each of them: the Claude API, Amazon Bedrock, Claude Platform on AWS, and Claude Models on Google Cloud (Anthropic managed). The three cloud platforms do not match the Claude API exactly, because some features and some session behavior differ there. Check those differences before assuming that something built against the Claude API behaves identically elsewhere.

**Models.** The model is part of the agent, the reusable definition that also holds the system prompt, tools, MCP servers and skills. The supported models, grouped by family, are:

- **Fable:** `claude-fable-5-2`, `claude-fable-5-1`, `claude-fable-5`
- **Mythos:** `claude-mythos-5-2`, `claude-mythos-5-1`, `claude-mythos-5`, `claude-mythos-preview`
- **Opus:** `claude-opus-5-6`, `claude-opus-5-5`, `claude-opus-5`, `claude-opus-4-8`, `claude-opus-4-7`, `claude-opus-4-6`, `claude-opus-4-5-20251101`
- **Sonnet:** `claude-sonnet-5-6`, `claude-sonnet-5-5`, `claude-sonnet-5`, `claude-sonnet-4-6`
- **Haiku:** `claude-haiku-5-5`, `claude-haiku-4-5-20251001`

That makes twenty identifiers. Two of them carry a date suffix, `claude-opus-4-5-20251101` and `claude-haiku-4-5-20251001`, so copy those in full.

**Data retention.** Zero Data Retention (ZDR) does not cover Claude Managed Agents, apart from self-hosted Managed Agents under Legacy ZDR. A session holds state, and its transcript persists until you remove it.